"App won't load / blank panel" is one of the entries in the Zoom Apps SDK forum checklist of the partner-built Zoom plugin for Claude. The entry names three most common causes. The app's domain may be missing from the Marketplace allowlist. The developer may be trying to run the app in a normal browser, which needs preview/demo mode. Mixed content may be blocked, or the dev tunnel may lack HTTPS.